To use the camera or microphone from an MCP App in Claude on mobile, call the browser API, such as `getUserMedia()`, right away and be ready for a refusal. On iOS, access requires a request in `_meta.ui.permissions` plus the user's approval, while Android provides none. A capability check beforehand won't help, because Claude on mobile leaves these features out of `app.getHostCapabilities()?.sandbox?.permissions`.